**Cancellation and kill compared for self-hosted memory**

Cancellation and a kill are two ways to interrupt `EnvironmentWorker` (Python, TypeScript or Go SDK) in the middle of a self-hosted Claude Managed Agents session, and they treat memory stores differently. With cancellation, the final sync is skipped, but changed memory files are uploaded and the store directories are removed. With a kill, no teardown runs at all. Unsynced edits are then lost, and the leftover directory under `/mnt/memory/` must be deleted before the next session that attaches the same store.